**Q: I figured that setting `name` in my plugin skill's frontmatter would let people type a short slash command without the plugin's name in front. It still has the prefix. Bug?**

That is the intended behavior in Claude Code. A plugin skill's command follows the form `/<plugin>:<directory>`, where the last segment defaults to the directory containing `SKILL.md`. So `skills/review/SKILL.md` in a plugin called `my-plugin` runs as `/my-plugin:review`.

The frontmatter `name` field swaps out only that last segment. If you set `name: check` in the same file, the command becomes `/my-plugin:check`. The plugin prefix remains in both cases, so `name` changes the part after the colon and leaves the part before it alone.